A backend developer at a tutoring company needs a server that calls Zoom's API on behalf of the whole account, and she doesn't want to write code by hand that renews access whenever it runs out. The Zoom plugin has a worked example for this. It is a partner-built Claude plugin in Anthropic's knowledge-work-plugins GitHub repository, and its oauth skill includes a file titled "S2S OAuth with Redis Caching (Production Pattern)", at `partner-built/zoom-plugin/skills/oauth/examples/s2s-oauth-redis.md`.

S2S stands for Server-to-Server. The example describes itself as a "Production-ready Server-to-Server OAuth implementation with Redis token caching and auto-refresh middleware." The access token is kept in Redis, and a middleware function fetches a new one once the cached copy has expired. She can work through its numbered parts in order: dependencies, Redis configuration, token utilities, middleware, main application, an example route and environment variables.